To prevent cross-site request forgery (CSRF) during Zoom authorization, a SaaS app can generate a random value, keep it in the user's session, and check it again in the OAuth callback. The generating call, using Node.js `crypto`, is:

```javascript
crypto.randomBytes(16).toString('hex')
```

The result is stored as `req.session.oauthState`. "Building a SaaS App with Zoom OAuth Integration", a guide in the partner-built Zoom plugin in Anthropic's knowledge-work-plugins repository, lists this among its security considerations, and the value is the OAuth `state` parameter.